The Code Style Guidelines in the docx skill of the resume-generator demo (anthropics/claude-agent-sdk-demos) apply whenever Claude generates code for DOCX operations, meaning work on Word .docx files. Marked as important, they contain three rules: write concise code, avoid verbose variable names and redundant operations, and avoid unnecessary print statements.